`context.detach(token)` goes in a `finally` block when you tag an Anthropic Python SDK call with an end user. The `token` comes from `context.attach`, which attaches a `user.id` baggage entry (a key-value pair sent in the W3C `baggage` header) for the Claude API to put on its spans.

```python
from anthropic import Anthropic
from opentelemetry import baggage, context

client = Anthropic()

token = context.attach(baggage.set_baggage("user.id", "4f2a"))
try:
    message = client.messages.create(
        model="claude-opus-5-6",
        max_tokens=1024,
        messages=[{"role": "user", "content": "Hello, Claude"}],
    )
finally:
    context.detach(token)
```

The API drops an ID that contains an email address. It also leaves `user.id` unset for organizations with a HIPAA or FERPA data-handling restriction with Anthropic.